**Spend-alert banner and email**

The spend-alert banner in Claude for government appears on every page of the organization admin portal as the billing account's balance runs low, and again when the balance runs out and requests are refused. At those same points an email is sent to the organization's Owners and Primary Owners. The billing account is the pool that funds usage on self-managed seat tiers. An organization with only Anthropic-managed seat tiers gets neither the banner nor the email.